A new engineering manager, Dana, added her team's repository to Claude and asked, "Who changed the billing module last month, and which pull request introduced it?" Claude had no way to answer from what it had been given.

That limit is by design. Claude's GitHub integration gives Claude the names of files and what those files contain. Commit history, pull requests, issues, and repository metadata are not part of what Claude sees. Dana gets useful results when she asks about the code as it exists in the files, for example how the billing module is structured or where a given calculation happens. Questions about authorship, past changes, review discussions, or open issues fall outside what the integration retrieves.